A warehouse tool asks Claude to return shipment details in a fixed shape. Some calls describe that shape with a hand-written dictionary, and others hand a Python class to one of the SDK's helper methods. After the move to the `anthropic` Python SDK 1.x, only the dictionary calls break.

In 1.x, a raw dict passed as `output_format` must move under the `format` key of `output_config`. This holds everywhere, helper methods included. The helper form that passes a model class is untouched:

```python
# 0.x raw dict
output_format={...}
# 1.x raw dict
output_config={"format": ...}
# helper with a model class, unchanged
output_format=Model
```

A blanket find-and-replace on `output_format` would wrongly rewrite the class-based calls, so the developer checks the value at each hit. Dictionaries get converted, and `output_format=Model` in a helper stays as written.